Every Monday, a media buyer sets up the same campaign on several ad platforms, launches it, and then spends the week moving money toward whichever one performs best. Advolve, which uses Claude as the central orchestrator of its marketing platform, automated this work as its second stage. Co-founder João Sobreira said that after starting with creative assets, the company "expanded to automate the entire cross-platform campaign configuration, deployment, and optimization." According to Sobreira, Advolve uses machine learning for two jobs in this stage. One is allocating budgets dynamically across platforms. The other is adapting content to get the best return on ad spend. Setup, launch and ongoing tuning are all covered by the automation he described.